**How does the Compliance API Activity Feed attribute an event when the person hasn't finished logging in yet?**

It sets `actor.type` to `unauthenticated_user_actor`, the type for actions that happened before sign-in completed. A typical example is the `sso_login_initiated` activity.

This actor's fields are `unauthenticated_email_address`, `ip_address` and `user_agent`. Watch the name of the email field: a signed-in user appears as `user_actor` with `email_address`, whereas the pre-sign-in actor uses `unauthenticated_email_address`. If your code reads `actor.email_address` for every activity, add a branch on `actor.type` so that these events pick up the address from the right field.